Is it safe to change or retire a container template while agents are working on it? In Claude Managed Agents (beta), where that template is called an environment, sessions already in existence survive both actions. A configuration change reaches only new containers and older sessions hold on to their original config; that is the behavior of update, `POST /v1/environments/{id}`. Retirement bars new sessions for good while current ones keep going; that is archive, `POST /v1/environments/{id}/archive`.